`api.client()` yields the client you hand to your code when testing against the mock in Anthropic's beta Rust SDK for the Claude API. Here `api` is a `MockHttpClient`, and it comes third in the sequence: create the mock, queue a reply with `push_message`, then obtain the client. The mock is installed as a dev dependency with the `test-util` feature.

```bash
cargo add --dev anthropic --features test-util
```

```rust
let api = anthropic::transport::mock::MockHttpClient::new();
api.push_message(Message::mock("Hi"));
let client = api.client();
```